Lucia maintains her team's launch script, which starts Claude Code with `--model opus`. Her Claude Enterprise admin is about to disable the newest Opus release, and she wonders whether she must rewrite the script with a full model name first.

She doesn't have to. `opus` is a model family alias, a short name standing for a family of models. Under organization model restrictions (Claude Code v2.1.187 or later), the result depends on what the admin leaves enabled. If the alias's usual model is restricted but another version of the family is permitted, Claude Code uses the newest permitted version.

If the admin restricts every version of the family, the two ways of selecting it differ. Typing `/model opus` in a session is rejected. An alias supplied through `--model`, `ANTHROPIC_MODEL`, or the `model` setting doesn't stop the launch, and the session begins on an allowed model. Lucia's script starts either way.